Two offices of a private equity firm share a deck template. The New York style guide states margins in inches, the Frankfurt one in centimeters, and the developer automating slide edits sees only large whole numbers such as `500000` in the file's markup.

Those numbers are EMUs, the unit in which PowerPoint's OOXML format measures positions and sizes. The unit conversion table in the PowerPoint XML reference of the pitch-deck skill, which ships in the Pitch Agent plugin of anthropics/financial-services, puts 1 inch at 914400 EMUs and 1 centimeter at 360000 EMUs.

Converting is a multiplication. A half-inch margin becomes 457200 EMUs, and a 2 cm margin becomes 720000 EMUs. The results go into the position element `<a:off>` or the size element `<a:ext>`, for example:

```xml
<a:off x="457200" y="720000"/>
```